**Q: Do memory stores come into play when Claude Managed Agents runs in a self-hosted sandbox? If so, what am I supposed to configure?**

Yes, memory stores are part of the self-hosted sandbox setup in Claude Managed Agents. Three names are tied to them there: `ANTHROPIC_WORK_SECRET`, and the two settings `memory_sync_interval` and `memory_sync_deletions`.

Be careful not to confuse `ANTHROPIC_WORK_SECRET` with `ANTHROPIC_ENVIRONMENT_KEY`. Both appear in self-hosted sandboxes, which are configured with `config:{type:self_hosted}`, but `ANTHROPIC_WORK_SECRET` is the one associated with memory stores. For the values that the two sync settings accept, consult `https://platform.claude.com/docs/en/managed-agents/self-hosted-sandboxes.md`.